**Finding buyer priorities and real deal status**

Seeing which topics a buyer raises again and again takes enough call history, so a Claude Cowork call prep prompt should name the last three Gong calls. An accurate picture of deal status likewise draws on more than the stage field in the CRM. Claude can take it from the documents a rep keeps up, provided they sit in the working folder that Claude reads: the mutual action plan and personal notes.